The question writing tips in the job-post-builder skill of Anthropic's small-business plugin distinguish two kinds of interview question. Behavioral questions, which begin "Tell me about a time...", surface real evidence rather than hypotheticals. Situational questions, which begin "What would you do if...", are described as fine for roles where the candidate has no prior experience in that specific domain.